**SPIFFE identities that don't come from SPIRE**

*Our services carry JWT-SVIDs, but Idira Secure Workload Access issues them. Is SPIRE mandatory for calling the Claude API this way?*

No. Workload Identity Federation accepts workloads that hold SPIFFE JWT-SVIDs from SPIRE, from Idira Secure Workload Access or from another conformant issuer. Idira has a provider guide of its own, and the SPIFFE guide covers SPIRE and other conformant issuers.

The flow matches any other identity provider: the workload presents its signed JWT, Anthropic checks it against the trust rules you configured, and a short-lived Anthropic access token comes back, bound to a service account. In the Claude Console's **Connect workload** wizard, SPIFFE has no dedicated tile, so select **Custom OIDC**.